The phrasing an application chooses when it reports a safety classifier's refusal to Claude Opus 5.6 matters. If the conversation goes on afterward, the model might respond that the refusal seems to have been an error. Describing the refusal with the wording Anthropic suggests makes remarks of that kind less frequent. The behavior is known as a disputed refusal.